**Q: Fresh laptop, Claude Code installed. Is installing enough for `claude-cli://` links to open?**

No, one more step is needed. A `claude-cli://` link, called a deep link, opens Claude Code in a new terminal window only after Claude Code has registered its handler for that URL scheme with your operating system. To get that registration, start an interactive Claude Code session on the laptop and send a prompt in it.

The requirement is per machine. Having used deep links on your old computer doesn't cover the new one, so send a prompt in an interactive session on each machine where you plan to click these links. Once that is done, you can check it by pasting the minimal link into your browser's address bar:

```text
claude-cli://open
```